**Where do I see how the Claude models stack up against each other? I need to pick one.**

Go to the Models overview on Claude Platform. It compares Claude models along two lines: capability, meaning what each model can do, and cost. The Claude API quickstart examples name one particular model, for instance `Model::CLAUDE_OPUS_5_6` in the PHP SDK, but the model is a parameter of each Messages API request. When you decide which model to put in that parameter for your own project, the Models overview is the place to weigh capability against cost. It is one of the suggested stops once you are comfortable with the basics of the Messages API.